During code review at a surveying firm, one engineer flags a script that drafts site reports with Claude Opus 4.8 through the Messages API. The request names no level for how much work the model should put in. She suspects the API picks a lighter level than Claude Code did when a colleague prototyped the same prompt in the terminal.

The setting in question is the effort parameter. As of May 28, 2026, when Claude Opus 4.8 launched, it defaulted to `high` on that model across all surfaces, and both Claude Code and the Messages API were included.

So the script and the terminal prototype started from the same default. A Claude Opus 4.8 request that omitted effort ran at `high`, and the firm needed to set the parameter only if it wanted another level.